Yuki, a data engineer, scans the uploads from agent sessions for SQL statements that drop tables. Her scan works on small payloads, and she wonders about a large upload with the statement near its end.

The scan is a rule in a request hook, the `request` executable that Claude Code's self-hosted Agent Proxy runs before Anthropic checks a request. The hook gets the body only up to the limit in `SELF_HOSTED_AGENT_PROXY_HOOK_MAX_BODY_BYTES`. When the body is longer, `CLAUDE_AGENT_PROXY_BODY_TRUNCATED` is `1` in the hook's environment, and the proxy still forwards the whole body, including the part that the hook never saw. A rule that reads the body should therefore block such a request, which exit code 2 does:

```sh
if [ "$CLAUDE_AGENT_PROXY_BODY_TRUNCATED" = 1 ]; then
  echo "body too long to check" >&2
  exit 2
fi
```